The clinical-trial-protocol-skill in Anthropic's anthropics/life-sciences repository has two Python dependencies, which its SKILL.md marks as required for Step 2. They are installed with one command:

```bash
pip install -r requirements.txt
```

The first is scipy >= 1.11.0, listed for statistical calculations, and the second is numpy >= 1.24.0, listed for numerical operations. Together they support the statistical sample size calculations for clinical protocols.